An auction house keeps a brittle script that pulls past sale results from dealers' websites and breaks whenever a layout changes. The developer wants Claude to navigate and read the pages instead, and all of the company's Claude calls go through Amazon Bedrock.

The browser toolset, one of the browser and computer use SDK toolsets in the Python and TypeScript SDKs, is built for this. The SDK sends Claude's calls to a driver that the developer supplies, and the driver operates the browser. Amazon Bedrock supports the toolsets in beta through the Messages API on 10 models:

- Claude Opus 5.5, 5 and 4.8
- Claude Sonnet 5.5 and 5
- Claude Haiku 5.5
- Claude Fable 5.1 and 5
- Claude Mythos 5.1 and 5

The developer picks from these ten. Claude Opus 5.6, Sonnet 5.6, Fable 5.2 and Mythos 5.2 aren't listed for Bedrock.